Remediation tickets is the Rubrik Code Guardian feature that converts confirmed critical issues into tracked tickets. Rubrik's Claude Marketplace listing says the result is that fixes move forward without anyone copying findings over by hand. The feature is described for issues that are both confirmed and critical, within an AI code security service powered by Claude.